Some agent tasks call for repeated drafting and checking until a finished artifact passes a defined standard. Claude Managed Agents, a beta feature, handles this inside its harness: the agent produces a version, the version is graded against your rubric of criteria, and the agent revises. Three things end the cycle: meeting the rubric, reaching `max_iterations`, or an interruption. The feature is called an outcome, and it is what distinguishes a work session from a conversational one.